**Q: I had a Claude Desktop scheduled task in bypass permissions mode. I assume it stays in bypass mode after we migrate to the Enterprise Admin Console?**

No. A scheduled task that ran on Auto or in bypass permissions mode arrives on **Auto**, provided its tab offers Auto when the device migrates. The two tabs follow different rules:

- The Claude tab offers Auto only if `autoModeEnabled` is `true`.
- The Code tab offers Auto unless `autoModeEnabled` is `false` or a managed Claude Code setting turns Auto mode off.

A task that was turned on and arrives on Auto starts in that mode at its next scheduled time without asking the user. Admins can prevent this by turning off **Allow Auto mode** on the **Capabilities** page, and in any permission policy that turns it on, before users sign in. That disables Auto for every session and task.